# Prescriptive Versus Simple, Brute Force Versus Partitioned: Two Choices in Vulnerability Discovery

Discovery is the step in which models search code for vulnerabilities. Anthropic's May 27, 2026 guide "Using LLMs to secure source code," about working with Claude Opus, contrasts approaches on two questions.

## How much should the prompt dictate?

| Approach | What Anthropic reports |
|---|---|
| Prescriptive prompts | They make discovery worse; long checklists tend to reduce creativity and generate fewer novel bugs. |
| Simple prompts | Frontier models benefit from increasingly simple prompts in this phase. |

A short prompt still comes with information. The agent should be able to load context as needed, such as the threat model, architecture docs and past scan results. The prompt gives the "why" and "what" and leaves the "how" to the model. It may name a vulnerability class, describing what it does and where it tends to live. It also defines a structured report, with fields such as rationale, finding, impact and severity ordered so reasoning builds on each, plus an escape hatch for leaving weak findings early.

## How should the work be scaled?

| Approach | Outcome or rationale |
|---|---|
| Brute force | One team said: "We initially tried to just horizontally scale and send more agents, but saw limiting returns." Another got "tons of issues," most of them duplicates. |
| Partition first | The model divides the search space by attack surface, endpoint or component, so parallel agents don't converge on the same shallow bugs. A final system-level pass takes the partition-level findings as context. |

The `vuln-scan` skill in the guide's accompanying repo partitions the work. It reads `THREAT_MODEL.md`, the file recording the threat model, splits the target into focus areas and fans out parallel review agents per area. Later steps consume its structured findings directly.